**List Compliance Group Members (Claude Compliance API)**

List Compliance Group Members is a GET endpoint of the Claude Compliance API that lists the members of one group:

```
GET /v1/compliance/groups/{group_id}/members
```

The group in question is identified by `group_id`, a placeholder in the middle of the path. The path begins with the Get Compliance Group path, `/v1/compliance/groups/{group_id}`, and adds a final `/members` segment to it.